**Q: Odd one. When I install a Claude Code plugin by hand I see "Installed plugin:", but the log from my script says "Successfully installed plugin:". Am I running two different versions?**

The same version of Claude Code produces both. The wording of success lines from `claude plugin` commands depends on where the output goes. In a terminal, the word `Successfully` is left out, so you read `Installed plugin:`. When stdout or stderr isn't a terminal, the word stays, and you get a line like this:

```
Successfully installed plugin: formatter@my-marketplace (scope: project)
```

Keep that in mind if a script matches on the text. For scripts, `claude plugin install` also has a `--json` flag, which prints the result as one JSON object on the last line of stdout instead of the human-readable message.